# Omitted Versus `null`: Comparing Override Fields in a Claude API Fallback Entry

In the Claude API's beta Messages API, a `BetaFallbackParam` is one entry in the `fallbacks` chain, naming a substitute model to try after a decline for policy reasons. Its optional fields differ in how they treat a missing value and a `null`. The `speed` and `thinking` rules below apply with the `server-side-fallback-2026-07-01` beta header.

| Field | Left out | Set to `null` |
|---|---|---|
| `max_tokens` | The request's `max_tokens` is used | The request's `max_tokens` is used |
| `speed` | `fast` only if the request sets `speed` to `fast` and the organization can use fast mode on the entry's `model`; `standard` otherwise | `standard` |
| `thinking` | The request's `thinking`, when the entry's `model` supports that `type` | The `type` the entry's `model` uses when a request leaves out `thinking` |

Of the three, `max_tokens` treats both cases identically, and a number in that field takes the place of the request's value for the attempt. For `speed` and `thinking`, an omitted field can follow the request, while `null` gives a result that doesn't depend on the request's speed or thinking `type`.

An omitted `thinking` can also end at the type the model uses when `thinking` is unset. That happens if the request doesn't set `thinking`, or if the model doesn't support the request's `type`, apart from `between_tools`, which becomes `disabled` where the model supports that. The request's `thinking.display` still applies where the model allows it.

The fourth override, `output_config`, is a `BetaOutputConfig` or null. It holds output parameters for the attempt and is merged with the request's `output_config` field by field.